**Messaging another session by name from Claude Code**

To have Claude contact a different Claude session directly, a Claude Code user can name that session in the prompt with an `@` mention. Delivery goes through `SendMessage`. Version 2.1.232 (August 13, 2026) introduced this and removed a confirmation step. Earlier, `SendMessage` asked to confirm with a ref first; from that version it began delivering to a bare name, provided the name was an exact match for one live session.